**Same request, different model, different switch**

A team that calls several Claude models through the Messages API can't assume a single on/off rule for reasoning before the answer. The starting state is on, though where it starts off, the team has to set the `thinking` parameter to enable it. Shutting it down is conditional too, since only some models take the value that does so. Before relying on answers with no thinking, confirm that the chosen model accepts this setting:

```text
thinking: {"type": "disabled"}
```